**Where a Claude Code plugin's background monitors come from**

A Claude Code plugin can ship persistent background commands, called monitors, without naming them in its manifest at all. Placing them in `monitors/monitors.json` is enough, because Claude Code picks that file up when it exists and `plugin.json` says nothing about monitors. Authors who prefer a different `.json` file, or who want the entries written as an array directly inside `plugin.json`, set the `monitors` key nested under `experimental`, written `experimental.monitors`.